`open(file_path, "w", encoding="utf-8", errors="replace")` is the call to use when Python code saves the result of a `str_replace` command from the Claude API's text editor tool (`str_replace_based_edit_tool`). Its last argument writes `?` in place of invalid Unicode. That matters because an error at this step would leave the file empty. Here `content` is the file's original text:

```python
new_content = content.replace(old_text, new_text)
# Write ? for invalid Unicode, since an error here would leave the file empty
with open(file_path, "w", encoding="utf-8", errors="replace") as f:
    f.write(new_content)
```